# Runbook: triaging 400 errors after a Claude Fable 5.2 or Claude Mythos 5.2 cutover

Four breaking changes in the Messages API are shared by two migrations: Claude Fable 5 to Claude Fable 5.2, and Claude Mythos 5 to Claude Mythos 5.2. Check a failing request against each in turn.

| Check | Failing condition | Action |
|---|---|---|
| Forced tool choice | `tool_choice` type is `any` or `tool` | Use `auto` and an explicit instruction |
| Computer use | `tools` includes `computer_20251124`, on any platform but Amazon Bedrock | Declare `computer_toolset_20260801` and update the agent loop |
| Advisor tool (beta) | The advisor is a model other than Claude Fable 5.2 or Claude Mythos 5.2 | Set the advisor's `model` to `claude-fable-5-2` or `claude-mythos-5-2` |
| Edited history | Earlier turns, `system` or `tools` changed ahead of a `thinking` block | Follow the steps below |

The advisor failure arises when only the executor, the model running the request, was updated. A Claude Fable 5 or Claude Opus 5.5 advisor is valid under a Claude Fable 5 executor and rejected under a Claude Fable 5.2 one.

**Locating history edits** (for code that builds `messages` itself):

1. Add the `thinking-binding-controls-2026-08-01` beta header.
2. Set `prefix_mismatch_behavior: "drop_block"` and run a session on `claude-fable-5-2`, or `claude-mythos-5-2` for a Mythos migration.
3. Log `input_transformations` and resolve all `prefix_binding_mismatch` entries.

**Production setting on Claude Fable 5.2.** The default, `"error"`, fails mismatched requests, and you monitor the 400 errors. With `"drop_block"`, requests continue without the affected reasoning, and you monitor `input_transformations`. Use it only until the edits are fixed, since dropped blocks can push output tokens up.